Turning a prompt into an approximate dollar figure on the Claude API requires two numbers: how many input tokens the prompt has, and what the chosen model charges for one input token. Their product is the estimate. An 8,000-token prompt for `claude-opus-5-6`, at $0.000004 per input token, works out to $0.032. That figure says nothing about output cost and should be read as an estimate. The per-token price comes from the model's pricing, and the token number is the `input_tokens` field returned by `client.messages.countTokens` in the TypeScript SDK.